Zero data retention (ZDR) does not cover Claude's MCP connector, the beta feature that connects the Messages API to remote Model Context Protocol (MCP) servers. The connector is also not HIPAA eligible. Both statuses apply to `/v1/messages` requests that include `mcp_servers`. Data exchanged with the servers, including tool definitions and execution results, is retained according to Anthropic's standard data retention policy.